A district reviewing how Anthropic secures educator data can audit Anthropic's controls once per year, and a new subprocessor comes with advance notice and a 15-day objection window. Stored data is encrypted with AES-256, while data in transit uses TLS 1.2 or better. Access goes only to staff with a need for it, behind multi-factor authentication on each system holding the data. Yearly penetration testing and third-party audits, plus certifications such as SOC 2, complete the security measures of Claude for Teachers.